**Q: Am I reading this correctly? For inbox email notifications in Zoom Contact Center, the update path seems to be singular while the list path is plural.**

Yes, the two paths differ by a final "s". In the Zoom Contact Center API, updating an inbox email notification uses PATCH on the singular `email_notification`, with the operation ID `Updateaninboxemailnotification`. Getting the inbox email notification list uses GET on the plural `email_notifications`, with the operation ID `Getinboxemailnotificationlist`.

```
PATCH /contact_center/inboxes/{inboxId}/email_notification
GET   /contact_center/inboxes/{inboxId}/email_notifications
```

The Contact Center reference in the Zoom plugin for Claude lists them this way, and it states that its methods and paths are generated from the `paths` object of the official Zoom API Hub.